**Q: Set my Claude Managed Agents session budget to "500". With six agents, is that $500 apiece? And does everything halt together at the limit?**

No on both counts. The amount is in cents, so "500" means $5. It is also a single cap for the whole session: in Claude Managed Agents (beta), all session threads (one per working agent) draw on the same budget, so your six agents share that $5.

Cost is computed thread by thread, at the price of the model served to that particular thread. Agents on different models therefore count against the shared cap at their own models' prices.

As the cap is reached, threads pause independently of one another. Don't write code that expects all six to stop at the same moment.